The "Best so far" line comes directly below the status table in a `/claude-api hillclimb` run on a Claude-powered app. It states the leading round and the next thing to try. In a sample run where round 1 added a when-to-search rule and round 2 set `effort=medium`, it reads:

```
Best so far: round 1 (test 0.70). Next: combine round-1 rule with `effort=medium` and re-check latency.
```

The leader is cited with its test score.